The move from an annual Claude Pro plan to the Ultra plan works differently when the user's billing address has changed. In that case the user must cancel the Pro subscription and wait for its end date. Only after that date can they sign up for a new Ultra subscription with the new billing address.